**Union discriminators in the Anthropic C# SDK v13**

A union class represents a value that can take one of several shapes, called variants. `ContentBlock` is a union, and `TextBlock` is a variant class. The discriminator is the property that tells which variant is present, and it is usually `Type`.

Up to v12, a union's `Type` was a `JsonElement`, and code compared its string. Version 13.0.0 of the `Anthropic` package, the first for Claude API version `2026-10-21`, declares it as `ApiEnum<string, T>`. Here `T` is a new enum with a member for each variant, such as `ContentBlockType`.

```csharp
// v12
if (block.Type.GetString() == "tool_use") { }

// v13
if (block.Type.Value() == ContentBlockType.ToolUse) { }
```

`RawMessageStreamEvent.Type` follows the same pattern. The string remains available: `block.Type.Raw()` returns it, even when the installed SDK version has no enum member for that value.

Two boundaries define the scope of the change. First, it reaches beyond properties named `Type`. A few unions are told apart by `Name` or `Command`, and those properties, for example `BetaMemoryTool20250818Command.Command`, also become `ApiEnum<string, T>`. Second, it stops at the variant classes. Code that reads `TextBlock.Type` still receives a `JsonElement`, so a blanket replacement of `GetString()` with `Value()` would touch lines that should stay as they are.

The same release changes behavior for applications that reach Claude through the `IChatClient` adapters created by `AsIChatClient()`. Those adapters now ignore three sampling options: `ChatOptions.Temperature`, `ChatOptions.TopK` and `ChatOptions.TopP`. Values assigned to them have no effect in v13.